**Checking whether Anthropic has limited a customer**

Noor leads support tooling for a homework-help service built on the Claude API. She wants agents to see whether Anthropic currently has any limit on a given student. In testing, the fields she expected were missing from the response altogether.

The Claude API's `UserProfile` object, which `POST /v1/user_profiles` returns, has an `enforcement_actions` array. It lists the enforcement actions (restrictions or bans) open on the profile and is empty when none is open:

```json
{
  "enforcement_actions": [],
  "enforcement_status": "unrestricted"
}
```

An empty array differs from a missing field. Both `enforcement_actions` and `enforcement_status` are absent under the `user-profiles-2026-09-04` and earlier beta headers. If Noor's code sends one of those headers, the response tells her nothing about enforcement, and her tool should not display the student as clear.